A third-party developer who wants a plugin served across Claude products should not send it as a pull request to anthropics/claude-plugins-official on GitHub. The repository's README says plainly that "Pull requests to this repository are not monitored." Submission and later management of a plugin now happen elsewhere, and plugins accepted through that route reach Claude products from there. The address is claude.ai/directory/manage.